A restaurant review site has two jobs that share one JSON shape of cuisine, sentiment and summary. One is a backlog of 200,000 old reviews that nobody is waiting on. The other is a preview that an editor watches fill in on screen. The developer currently loops over the backlog one request at a time and shows editors a spinner.

Structured outputs, set with a schema in `output_config.format` on the Claude API, work with a feature suited to each job. Batch processing handles the backlog at scale with a 50 percent discount. Streaming serves the preview by delivering the output in pieces, with JSON outputs arriving one key and value at a time.

Piece sizes might change, so the preview should not depend on them. Check the stop reason before parsing in both jobs; when streaming, it appears in the `message_delta` event.